**`cited_text`**

`cited_text` is a field in the citations Claude returns when the citations feature is enabled on a provided document, for example on Google Cloud's Vertex AI. It holds the exact text from the document that Claude is referencing. In a citation for a PDF, it appears together with `document_index`, `document_title`, `start_page_number` and `end_page_number`.